**Decision guide: where to look for Claude Tag rule details**

Claude Tag records changes to proxy rules in the Activity Feed while the Compliance API is on. A proxy rule is a domain entry, or the hosts and paths that get a Bundle credential. The Claude Tag API, in beta for Claude Enterprise organizations only, and claude.ai hold details that the feed leaves out. The right place depends on the question.

| Question | Where to look |
| --- | --- |
| What did a change alter in hosts, ports, methods or action? | The rule event, set beside the previous event with the same `rule_id` |
| What do a domain entry's path patterns say now? | Read the domain entry |
| What does a credential's path text say now? | Read the credential |
| Which paths does a read-only credential have? | claude.ai only |

The feed suits questions about history. Lining up `ccr_agent_proxy_rule_created` and `ccr_agent_proxy_rule_updated` events by `rule_id` reveals how a rule moved from one state to the next. One comparison routine covers both kinds of rule, because credential rule events and domain entry rule events share a set of fields: `hosts`, `ports`, `methods`, `hosts_truncated`, `ports_truncated`, `path_pattern_count` and `action`.

Path wording is where the feed stops helping. If someone rewrites a path prefix or path pattern, no comparison of events exposes the edit, and a direct read of the domain entry or credential is the way to get the present text. A script can't retrieve a read-only credential's paths through the API, so a person needs to view them in claude.ai.